Rows in a hillclimb eval report from the claude-api skill are clustered by a single primary key. Schema v1 kept that key in a singular `category` field. Schema v2 takes it from the first position of an ordered list of strings and treats later positions as secondary filters. A row labeled `["coding", "python"]` is grouped under `coding`, and reversing the two strings would group it under `python`. The list is the optional `tags` field of an `Example` (one row of the eval set), and the grouping key is `tags[0]`.